# Troubleshooting: "I have many MCP event subscriptions and cannot find a batch call"

**Applies to:** the Events extension of the Model Context Protocol as accepted in SEP-3415 (created 2026-10-05, Final). Consult the current specification for later revisions.

**Symptom.** A client watches dozens of event types and issues one request for each. The developer looks for a way to put them all in a single `events/poll` (request/response delivery) or `events/stream` (push delivery) call.

**Cause.** No such option exists. Each of those requests carries exactly one subscription. Over Streamable HTTP, each request names its single event type in a header:

```http
POST /mcp HTTP/1.1
Mcp-Method: events/poll
Mcp-Name: incident.created
```

The proposal treats batching as a transport-level concern, and HTTP/2 multiplexing makes a request per subscription cheap. Protocol-level batches would have needed rules for coalescing heterogeneous `nextPollMs` values, result shapes for partial failure, error routing per entry and duplicate-ID handling.

**Fix.** Keep one request per subscription. A client with many subscriptions on HTTP/1.1 should expect to coalesce at the transport and not in the protocol.

**A workaround that does not apply.** Developers who know the Tasks extension may try a `subscriptions/listen` filter, because Tasks delivers `notifications/tasks` through a `taskIds` filter field. Events does not deliver pushed occurrences that way. A push subscription has its own arguments, cursor, `maxAgeMs`, confirmation, gap signal, heartbeat cursor and termination error, and a dedicated `events/stream` request confines all of them to one JSON-RPC request. The client can also add or drop a subscription without reopening a stream that carries other notifications.